**I keep telling Claude the same preferences at the start of each conversation, and honestly it's getting old. Is there somewhere I can write them once so they always apply?**

Yes, global instructions do that job. They are standing instructions that you write for Claude, and they are placed in Claude's context in every chat. That makes them different from the system prompt, which is also present in every chat but is written by Anthropic.

One cost to weigh: since global instructions are always included, they take up room in Claude's context window each time, whether or not the conversation needs them. For background that matters only in some conversations, a folder of files that Claude reads when a task calls for it is the better fit.